An engineer at a game studio supports an internal tool that helps writers draft quest dialogue. He has a storage bucket and wants to use the studio's own encryption key, but he can't find where Claude Platform accepts either one.

Both resources for Enterprise Frontier Safeguards (EFS, in beta) are added at the organization level. An Organization Admin opens the Data retention page in the Claude Console at platform.claude.com/data-controls/retention and chooses **Organization** at the top of the page. The bucket and the key are added from that view.

The key takes two steps, in order. He first creates it in the studio's own key management service, which is what makes it a customer-managed key. He then registers that key with Anthropic under **Encryption keys**. Only after creation and registration can a workspace select it.